Finishing a task leaves an agent in Claude Managed Agents waiting for input, and the arrival of a new event sets it working again. A session, the stateful interaction with the agent, reflects this back-and-forth in its status. The waiting phase after a completed task is reported as `idle`, and the phase of active work is reported as `running`.